On weekends, Priyanka hunts for flaws in public bug bounty programs and reports them through coordinated disclosure. Nobody hires her for it, yet the systems belong to other companies, and she wonders whether that makes her work a service to customers. Under Anthropic's Cyber Verification Program (CVP), it counts as internal use. Internal use covers security work on your own organization's code, products, and infrastructure, and it also includes bug bounty research and coordinated disclosure done independently, within the program's rules, rather than for a client. Every approved tier (Defense Access, Red Team Access, and Specialized Access) covers internal use. As an individual, Priyanka can apply for Defense Access, which is available on paid plans such as Pro, Max, and Ultra. Doing security work for a client would be external use, which needs a separate approval.